Better file system performance is the reason a Windows user might stop running Claude Code through WSL. When WSL searches drag or return fewer matches than they should, the penalty for reading across file systems may be to blame. One way to deal with that is to leave WSL out and use Claude Code on native Windows.